Anthropic's August 2026 guide to cost visibility and control in Claude suggests asking two questions about a project. First, what would the work have cost without AI, whether in resources, in time, or in never attempting it at all? Second, is the task hard, requiring judgment and reasoning, or just large, meaning a high volume of straightforward work? The guide says the first answer is specific to the business and that no vendor can measure it. The second can be addressed by matching the model to the work.